**Already have an implementation plan. Which Superpowers command runs it?**

Use this slash command:

```
/execute-plan
```

In the Superpowers plugin for Claude Code, `/execute-plan` runs batched implementation plans with review checkpoints. The plan is carried out in batches, and the checkpoints provide points for review along the way. It is one of the slash commands through which the plugin's skills are invoked. Another is `/brainstorming`, which belongs to the earlier stage of exploring requirements and design before implementation. The plugin also includes a code-reviewer agent that evaluates implementations against plans, coding standards and architectural principles.